Tomasz, building a video kiosk for a museum, has a native C++ object that receives camera frames and must report them to a .NET object. He worries that the garbage collector could remove the .NET object while the native one still needs it.

The gcroot pattern addresses this. The Zoom plugin's UI Integration Guide for Zoom Video SDK Windows (anthropics/knowledge-work-plugins) uses it in the WinForms wrapper to turn native callbacks into managed events. A native class, `VideoPreviewHandler`, derives from `IZoomVideoSDKRawDataPipeDelegate` and stores the managed wrapper, `ZoomSDKManager`, in a `gcroot` member:

```cpp
class VideoPreviewHandler : public IZoomVideoSDKRawDataPipeDelegate {
private:
    gcroot<ZoomSDKManager^> m_managedHandler;  // Prevents GC
    
public:
    VideoPreviewHandler(ZoomSDKManager^ handler) : m_managedHandler(handler) {}
```

Holding the reference as `gcroot<ZoomSDKManager^> m_managedHandler` prevents the wrapper from being garbage collected, so the handler can call back into it when a frame arrives.